**Q: Can I treat Claude Code's safety events as a complete record of permission prompts on v2.1.307 to v2.1.311?**

No. Several kinds of calls have no `claude_code.safety_event`, apart from `"sandbox_network"`, `"sandbox_other"`, or `"hook_review"` events sent after they run. Check the `tool_decision` event in your OpenTelemetry data for calls such as these:

- A call approved at a prompt with no category, such as the `default` mode prompt for an edit inside your working directory
- A call that a `canUseTool` callback or `--permission-prompt-tool` tool approved at a prompt only a `PreToolUse` hook required
- An `AskUserQuestion` or `ExitPlanMode` call, whether declined or not

On Claude Code v2.1.312 and later the safety event isn't sent at all, and no setting turns it on.